A data scientist whose employer uses Claude Enterprise asks for a higher personal spending cap during a busy project, and her request is approved automatically. She wonders whether the higher cap is now permanent. By default it is not.

When a Claude Enterprise member's spend-limit increase request is approved automatically, an automatic raise is set on that member's per-user limit. In the Claude platform's organization API the raise is a `SpendLimitAutoRaise` object, found in the `auto_raise` field of the member's `SpendLimit` object.

The raise has an `expires_at` value, and Anthropic reverts the limit some time after it, so the data scientist should not treat `expires_at` as the exact moment of the change. There is one exception: if the limit is set to a different amount first, the revert does not happen.